**How to Initialize Zoom Phone Smart Embed and Place a Call**

These steps follow the Smart Embed postMessage Bridge Pattern, an example in the phone skill of the partner-built Zoom plugin (anthropics/knowledge-work-plugins repository). The host page is the web page that contains the Zoom Phone Smart Embed iframe, and it controls the phone by posting messages to that iframe.

**Step 1: Get the iframe and set the target origin.** Select the element with the ID `zoom-embeddable-phone-iframe`, and keep `'https://applications.zoom.us'` in a constant. Every command passes that constant as the second argument to `postMessage`.

```javascript
const ZOOM_ORIGIN = 'https://applications.zoom.us';
const iframe = document.querySelector('#zoom-embeddable-phone-iframe');
```

**Step 2: Wait for readiness.** The example advises calling Smart Embed APIs only after the iframe readiness callback has fired, so hold both commands below until then.

**Step 3: Send the configuration.** Initialization is a message of type `zp-init-config`, with the configuration object carried in `data`.

```javascript
function initSmartEmbed(config) {
  iframe?.contentWindow?.postMessage({
    type: 'zp-init-config',
    data: config,
  }, ZOOM_ORIGIN);
}
```

**Step 4: Dial.** A call is placed with a message of type `zp-make-call`. Its `data` holds three fields: `number`, `callerId` and `autoDial`. The first two come from the function's arguments, while `autoDial` is fixed at `true`.

```javascript
function makeCall(number, callerId) {
  iframe?.contentWindow?.postMessage({
    type: 'zp-make-call',
    data: { number, callerId, autoDial: true },
  }, ZOOM_ORIGIN);
}
```

Both functions share one shape: an object with `type` and `data`, posted through `iframe?.contentWindow?.postMessage` to the Zoom origin.